An agent identity token in self-hosted Claude Managed Agents is a short-lived JSON Web Token that the server signs to name an agent on its MCP calls. Anyone holding it can act as that agent at the token's audience until expiry, which is why it belongs only with MCP servers run by an operator you trust. The `urls` under each audience restrict where the server sends it:

```yaml
agent_identity:
  issuer: https://agents.example.com
  key_file: /run/cma-server/agent-identity/signing-key.pem
  direct:
    audiences:
      - audience: https://mcp-gateway.example.com
        urls:
          - https://mcp-gateway.example.com
```